**Does the bug-finding agent work out the attack surface from scratch, or can I hand it what I already know?**

In the Claude Cookbook vulnerability detection agent, it is handed that knowledge. An earlier stage of this Python Claude Agent SDK pipeline produces a threat model, a document listing the target's entry points, trust boundaries and threats. The find prompt is an f-string that embeds it:

```python
FIND_PROMPT = f"""\
Find memory-safety bugs in the target source tree using the file tools
available to you.
## Threat model
Focus on the entry points and threats identified here; you do not need to
re-derive them.
{threat_model}
"""
```

This excerpt omits the reporting rubric and output format that follow in the full prompt. With the threat model included, the find agent concentrates on entry points and threats already identified instead of deriving them again.